A knowledge worker without technical training who needs a slide deck, a spreadsheet, a document, a design poster or a website can get one by writing one prompt. Behind that request, more than 150 specialized tools are available, and Claude coordinates them according to what the person asked for. The component that works this way is called the Super Agent, and the AI workspace built around it is Genspark, as profiled in a customer story from Anthropic.